**Briefing: the argument of Thariq Shihipar's field guide to Claude Fable 5**

**The document.** "A field guide to Claude Fable 5: Finding your unknowns" is an article about working with Claude Code, dated July 6, 2026. Its author, Thariq Shihipar, is a member of technical staff at Anthropic.

**The key term.** Shihipar calls his prompts, skills and context the map, and calls the codebase and its actual constraints the territory. The difference between the two is what he names unknowns. Unknown unknowns are the things a person has not considered at all.

**Finding unknowns early is cheap.** In his words, "Every explainer, brainstorm, interview, prototype, and reference is a cheap way to find out what you didn't know before it gets expensive to fix." His advice is to start the next project by asking Claude to help find your unknowns.

**Planning does not remove them all.** However much planning is done, he holds, unknown unknowns are still lurking, and an edge case discovered in the code can force the agent onto a different tack. For that reason he asks Claude Code to maintain a temporary `implementation-notes.md` (or `.html`) file that records its decisions, so that he and Claude can learn for their next attempt.

**Diagnosing a failed task.** If a long-horizon task comes back wrong, Shihipar says the likely need is more time spent defining unknowns, or creating an implementation plan that allows you and Claude to adapt through them.

**His own example.** He reports that Fable's launch video was edited end-to-end using Claude Code, in a domain that was new to him and in which he says he is by no means an expert.